**Q: We share short links that bounce visitors to another website. I pasted one into a user message like you're supposed to, and `web_fetch` still can't get it. What's left to try?**

The bounce is the thing to check. In self-hosted Claude Managed Agents, putting a URL in a user message is the remedy for the `url_not_in_prior_context` error, which arises because `web_fetch` retrieves only URLs from certain sources. A fetch can still fail after that step.

Confirm whether the link redirects to another site. If so, work out the address where it finally lands and have your client send that final URL instead of the short link.